To estimate spending on a recipe-scaling assistant, a developer counts the words of reasoning printed in the logs. The lines are short, so reasoning looks nearly free.

Word counts are the wrong measure here. The assistant calls the Claude API with `thinking={"type": "adaptive", "display": "summarized"}`, and that `display` value gives thinking blocks summary text to print. The summaries don't show what the thinking cost. The token counts in the response's `usage` object do, and the Python SDK exposes them like this:

```python
print(response.usage.output_tokens)
if details := response.usage.output_tokens_details:
    print(details.thinking_tokens)
```

The first number is the response's total output, and the second is the part of it spent on thinking. When one answer takes several requests because of tool calls, the developer sums both numbers over those requests.